# Four questions developers ask about delegation in Claude Managed Agents

In a multiagent session of Claude Managed Agents (beta), a coordinator agent hands work to subagents, and each agent runs in its own thread.

**Can I choose the subagents at the moment I create a session?**
No. The roster, meaning the set of agents available to the coordinator, lives in `multiagent`, a top-level field of the agent. Update the coordinator first and then start a session that points at it. Passing the roster to `sessions.create()` or listing it in `tools[]` is the wrong approach.

**Does a subagent see what the user told the coordinator?**
It does not. The filesystem is common to all threads, while conversation history and tools are separate. When a user says "skip the archived folders", the coordinator has to repeat that in the message it delegates or save it to disk.

**Can a subagent manage subagents of its own?**
Only the session's coordinator delegates, so any depth beyond 1 is rejected as a validation error. Creating or updating an agent fails if its roster includes an agent that has `multiagent` set. Both `multiagent` types trigger the failure, and so does an agent whose workflows are disabled.

**I disabled `subagents.inline_agents`. Is that enough when dynamic workflows are on?**
One more step remains. Inline agents are agents that the coordinator defines itself, and dynamic workflows let it start runs for work with many pieces. On a `multiagent_20261001` agent with workflows on, `inline_agents` has to be set to `{"type": "disabled"}` in two places, under `subagents` and under `workflows`. The workers are then listed in `workflows.predefined_agents`.